`ProcessEnvironmentWork`, the IAM action meant for self-hosted environment workers on Claude Platform on AWS, is the exception to a full write block on sessions. Denying `CreateSession`, `UpdateSession`, `ArchiveSession` and `DeleteSession` closes every write route under `/v1/sessions`. A principal that holds `ProcessEnvironmentWork`, however, can still stop a session when that session runs in a self-hosted environment.